**No signature, no block: thinking that was cut short**

Sending a half-written `thinking` block back to Claude isn't possible in one Claude API setup, because the block was never signed and never placed in `content`. Code that tries to pick up the reasoning from the response's blocks finds nothing to work with, and the continuation depends on the token alone. This is the behavior when Resumable Messages is turned on.